**Q: I'm new to this. Token refresh for one Sign in with Claude user worked yesterday, and today it returns `invalid_grant`. I changed no code. Could the user have caused it?**

Yes. One possible cause is that the user unlinked your app on claude.ai, which they can do in **Settings > Account** under **External apps you signed in to with Claude**. Unlinking ends the sign-in connection, the lasting link between your app and their Claude account, and the refresh token stops working at once. Anthropic sends your app no notification about it.

Other causes give the same error: a click on **Log out of all devices**, or an expired or replaced refresh token. Treat the user as signed out and send them to sign in again with offline access. Sign in with Claude is in beta.